**Can a Cloud Run service call the Claude API using only its Google identity? What's the sequence?**

It can, through Workload Identity Federation (WIF), once your Anthropic organization has a federation issuer, service account and federation rule set up for it. At runtime there are three steps:

1. The service asks the Google Cloud metadata server for a Google-signed identity token.
2. It exchanges that token at `POST /v1/oauth/token`.
3. It calls the Claude API with the access token that comes back.

The returned `access_token` starts with `sk-ant-oat01-`, and the accompanying `expires_in` value is in seconds. The sequence is the same on Cloud Functions, App Engine, Compute Engine and GKE with Workload Identity. If you use Claude Models on Google Cloud (Anthropic managed), skip this setup and authenticate with Google Cloud credentials instead.